**I want a customer to approve billing their Claude organization through my app. What goes in the first request?**

Claude Platform OAuth (beta) starts a billing connection with a pushed authorization request (PAR), a `POST` to `https://auth.claude.com/v1/oauth/par`. The body, with placeholders in capitals and a client assertion (your identity provider's JWT) for authentication:

```json
{
  "response_type": "code",
  "client_id": "YOUR_CLIENT_ID",
  "redirect_uri": "YOUR_REGISTERED_REDIRECT_URI",
  "scope": "billing:attribution offline_access",
  "state": "RANDOM_SINGLE_USE_VALUE",
  "code_challenge": "YOUR_CODE_CHALLENGE",
  "code_challenge_method": "S256",
  "connection_type": "organization_shared",
  "connection_auth_target": "platform",
  "user_profile_id": "CUSTOMER_USER_PROFILE_ID",
  "client_assertion_type": "urn:ietf:params:oauth:client-assertion-type:jwt-bearer",
  "client_assertion": "JWT_FROM_YOUR_IDENTITY_PROVIDER"
}
```

The `scope` is either `billing:attribution` alone or `billing:attribution offline_access`. Adding `offline_access` also gives your app a refresh token. `user_profile_id` identifies the profile in your organization that represents this customer.